# Sensitivity label blocking in Claude's Microsoft 365 connector

Claude's Microsoft 365 connector lets people ask Claude about their Outlook, SharePoint, OneDrive, and Teams content. Sensitivity label blocking makes the connector refuse certain files and email according to the Microsoft Purview sensitivity labels they carry. The feature is offered on Enterprise plans, with some exceptions.

## Setup

A Claude Owner or Primary Owner configures it in Claude under **Organization settings > Data and privacy**. That person connects the organization's Microsoft Entra tenant, which is the organization as it exists in Microsoft Entra, and then picks the Purview labels to block.

## What gets refused

Once labels are chosen, the connector turns away two groups of items:

- Content carrying one of the chosen labels. This covers Word, Excel, PowerPoint, PDF, and MP4 files stored in SharePoint or OneDrive, and Outlook email.
- Items that the connector checks but whose label it can't determine.

One exception limits the block. When a file is labeled but Microsoft reports no label for it, Claude can still read that file. An undetermined label therefore leads to a refusal, while a report of no label does not.

## Who is affected

The block follows the tenant. Everyone who connects with a work or school account from the tenant that the Owner or Primary Owner connected is subject to it.

The Claude help center article "Block files and email from Claude by sensitivity label" lists the settings to check and what label blocking doesn't cover.